**Q: Our lead wants to fix performance a piece at a time. I assume that's safer to deploy but costs more coordination and testing. Is that a fair read?**

That matches Anthropic's assessment. The article "Optimize code performance quickly," from October 6, 2025, calls this approach incremental refactoring: replacing inefficient code with proven alternatives by optimizing database queries, implementing caching and refactoring algorithms. It says the approach minimizes deployment risk but requires coordination across multiple engineers and extensive testing. The article also notes that large-scale optimizations span repositories and demand an understanding of complex interactions between system components.